**Already ran `ant auth login` on this machine. Will the TypeScript client for Claude Managed Agents see that, or must I paste a key into my source anyway?**

It can use that login. Install the SDK with `npm install @anthropic-ai/sdk`, then construct the client with no arguments:

```typescript
import Anthropic from "@anthropic-ai/sdk";

const client = new Anthropic();
```

This default form resolves credentials from the environment: `ANTHROPIC_API_KEY`, or `ANTHROPIC_AUTH_TOKEN`, or an `ant auth login` profile like yours. It is the preferred setup for local development, and keys should not be hardcoded.

The constructor also accepts an explicit key, as in `new Anthropic({ apiKey: "your-api-key" })`. Reserve that form for situations where one specific key must be injected. Managed Agents calls then go through `client.beta`, for example `client.beta.sessions.create`.